Nadia's design agency requires verified devices for steering Claude Code sessions from the web. Her colleague on another browser gets asked to sign in again, but in Chrome she has not been prompted at all, and she wonders whether the rule skipped her.

The likely cause is a device-bound sign-in. Some browsers, such as Chrome, can tie a claude.ai sign-in to a key stored on the computer using Device Bound Session Credentials (DBSC). Trusted Devices, the setting that requires an enrolled device and a recent sign-in before a member can view or steer a Claude Code Remote Control session, can accept that key. If claude.ai accepts it, the member might not be asked to sign in or enroll for as long as the browser keeps proving it holds the key. The prompts are skipped only on that condition, so Nadia may still see them in other browsers.